Marco maintains access tooling for a travel-booking site. His code that adds people to a workspace passes the workspace ID first, so he copies that pattern for promoting and removing people, and ends up with the arguments in the wrong places.

In the Python SDK for the Claude Admin API, the workspace member methods don't share one argument order. `add` and `list` take the workspace ID positionally. `update` and `remove` take the user ID positionally and receive the workspace through the `workspace_id` keyword. In a Claude Console organization, he runs these changes with an access token in `ANTHROPIC_AUTH_TOKEN` and `ANTHROPIC_API_KEY` unset. The two calls in their correct form:

```python
import anthropic

client = anthropic.Anthropic()

client.organization.workspaces.members.update(
    "user_01WxYzAbCdEfGhJkMnPqRsTu",
    workspace_id="wrkspc_01JwQvzr7rXLA5AGx3HKfFUJ",
    workspace_role="workspace_admin",
)

client.organization.workspaces.members.remove(
    "user_01WxYzAbCdEfGhJkMnPqRsTu", workspace_id="wrkspc_01JwQvzr7rXLA5AGx3HKfFUJ"
)
```